An application that still depends on an older Claude model may find it on another cloud platform. Claude Sonnet 4.5 has an exception for Amazon Bedrock (bedrock-runtime). Claude Sonnet 4 and Claude Opus 4 have one for Claude Models on Google Cloud (Google managed), and Claude Opus 4.1 has exceptions for that Google platform and for Bedrock. In the Message Batches API price table, these four models keep a listed batch rate and carry the label "retired".